**Claude for M365 and file weight**

Claude for M365 does its work inside your Office app. It sends each step to Office and then waits for Office to finish that step, so the weight of the file affects how quickly the work moves. Two things shorten the time Office needs per step: a smaller used range, meaning the part of a sheet that runs out to its last cell, and lighter formulas. A workbook trimmed in both respects responds faster while Claude works in it.